Pendo is a medium-sized software company in North America. It provides product analytics and AI tools that help companies understand user behavior and act on it to drive product adoption. Pendo built Novus, a product that detects and fixes usability issues in customer applications. Novus runs on Claude Managed Agents, Anthropic's suite of composable APIs for building and deploying cloud-hosted agents at scale.